**A size gauge and a nightly grading run**

A programming-course tutor shows instructors how many tokens a session has reached, and each night it grades finished sessions in bulk. Both jobs copy the live chat's request, and both broke when the chat began sending only new messages.

The live chat now uses message threads (Claude API beta, header `message-threads-2026-08-12`), which add a `thread` parameter to Messages API requests. Two other features don't accept that parameter:

- **Token counting** returns a 400 error when the request includes `thread`. For the gauge, count the full conversation along with `system` and `tools`.
- **Message Batches** lets an item with `thread` end as an `invalid_request_error` in the batch results, so check there for the failure. Each grading item needs its whole conversation and no `thread`.

The tutor's own stored transcript supplies the input for both.